A patent litigator is comparing two asserted claims against three accused products and wants to know how many tables to expect and what will sit at the top of each output.

The `/claim-chart` skill in Anthropic's claude-for-legal repository, part of the Litigation Counsel plugin, always calls for a markdown table in both of its modes, patent and civil. The unit is one table per claim, defense or patent claim per target, where a target is what the elements are mapped against, such as an accused product or prior art. Two claims against three products therefore means six tables. The skill also tells Claude to prepend the work-product header, which it takes from the `## Outputs` section of this file:

```
~/.claude/plugins/config/claude-for-legal/litigation-legal/CLAUDE.md
```